A solo founder built a test set for her invoice-parsing tool in a weekend, cutting corners on purpose to meet a demo date. She wants Claude to review it but expects a list of orders that ignores why she made those choices.

The `audit.md` file of the eval-audit-and-sweep skill, from Anthropic's "Picking the Right Model" workshop in the cwc-workshops repository, tells Claude to report differently. Findings are framed as observations and suggestions, with phrasing such as "something worth looking at is…" or "you might consider…" preferred over "this is wrong" or "you must change this." For each finding, Claude is to state what it observed, why it might matter and one concrete change, then let the user decide. The stated reason is that the eval's builder almost always has context Claude lacks, such as a constraint, a deadline or a deliberate tradeoff.